Authors of new Model Context Protocol (MCP) SEPs do not have to repeat the setup work that the conformance repository needed once. That work included publishing `MAINTAINERS.md`, listing the repository in MCP governance documentation, and making the conformance harness support a draft spec-version tag as a negotiable protocol version. It also included building the scenario scaffolding tool and defining the `sep-NNNN.yaml` traceability format with a schema. Together these were the prerequisites that SEP-2484 (created 2026-03-27) set for its own `Final` status.